**Finding out why the morning summary never arrived**

A bookkeeper has Cowork in Claude Desktop pull together a summary of open invoices every weekday on her own laptop. Some mornings nothing appears, and she has been opening old sessions one by one to guess what happened.

Claude Desktop v5.1231.0, released on 2026-11-10 with Claude Code 2.1.321 bundled, added run status to scheduled tasks that run on the user's computer, in both Cowork and Code. She can look at the task's card, which from that release could read "Last run failed", "Last run failed, will try again", "Needs input" or "Didn't run". When a run is due but hasn't begun, the card can give the reason, for example "Waiting for its previous run to finish".